`response.parsed_output` holds the parsed result of a structured outputs request in the Anthropic Python SDK. Structured outputs make Claude's response follow a JSON schema, and the attribute is read on the object returned by `client.messages.parse()` when a Pydantic class is passed as `output_format`.

```python
from pydantic import BaseModel

client = Anthropic()


class Payload(BaseModel):
    message: str


response = client.messages.parse(
    model="claude-opus-5-6",
    max_tokens=1024,
    output_format=Payload,
    messages=[{"role": "user", "content": "Write a message about an invalid email."}],
)

print(response.parsed_output)
```